**"Already shown above" is the wrong way to deduplicate for Claude**

The phrase "already shown above" is an example of a pointer, a short stand-in that replaces a repeated passage in a search result. Pointers should not be used in search results passed to a model through the Claude API. Faced with one, the model may run the search again or drop facts that it needed. The recommended alternative prints each passage a single time, tagged with every query that returned it, under the label the model uses to cite it.